Spark.E is the AI tutor on StudyFetch's learning platform, and it is powered by Claude. According to Anthropic's case study on StudyFetch, Spark.E can analyze lectures, generate study materials and provide 24/7 tutoring support in over 20 languages. Students can put natural-language questions to it about their course material, and the explanations it offers are tailored to individual learning styles.